The `thinking` type `"between_tools"` belongs to a single model in the Claude Messages API: Claude Sonnet 5.5. It switches off up-front thinking, while progress updates come back with text. The object holds `type` and nothing else.

```json
{
  "model": "claude-sonnet-5-5",
  "thinking": {"type": "between_tools"},
  "output_config": {"effort": "high"}
}
```

Effort, the setting at `output_config.effort`, has to be `low`, `medium` or `high`, because `xhigh` and `max` produce a 400 error. Sending `"between_tools"` to any other Claude model also gets a 400 error.